**Driving GPU jobs from a machine without a GPU**

A computer with no GPU can still host the Claude Code session for a binder design run, provided that the GPU steps go to a Kubernetes cluster as batch jobs. All the host requires is the `kubectl` command and a kubeconfig context pointing at that cluster. This is the requirement given for Route B on Kubernetes in Binder Gauntlet, the de novo miniprotein binder plugin in Anthropic's anthropics/life-sciences repository.